Between clients, a dog groomer wants to look over the graphics made for her spring posts, and she needs previews that still load when she gets to them.

The social-content-engine skill in Anthropic's small-business plugin tells Claude never to re-embed `design.canva.ai` URLs. Those are the thumbnail links in Canva's autofill response, and the skill says they expire within minutes and turn into broken placeholders. It gives Claude these routes instead:

- Let the native Cowork carousel render the tool result automatically.
- Or export each design via `POST /exports` and embed the permanent export URL.
- As the final fallback, link to the design's permanent edit URL, `https://www.canva.com/d/{design_id}`.

The first two are alternatives to each other, and the edit link comes last.